At a large retailer with a Claude Enterprise organization, an IT automation engineer looks after Claude's settings across hundreds of Slack channels. When a team asks why its channel is configured differently from another, she checks by hand and keeps notes in a wiki.

She can script this with the Claude Tag API, in beta for Claude Enterprise organizations since October 23, 2026. Requests carry the `experimental-claude-tag-2026-10-21` beta header and go to endpoints under `/v1/organizations/claude_tag/`. Those endpoints do three jobs:

- read and change Claude Tag settings on Slack channels and Slack workspaces
- show which settings apply in a channel and where each one comes from
- attach Access bundles

The second job answers the teams' question, because it traces every setting in effect to its origin. The first lets her script make the corrections.